**Why Claude keeps going without asking at every click**

A clinic receptionist asks Claude to work through a supply catalog in her browser. She expected a prompt before each click, yet Claude moves along steadily and stops only once with a question.

This is the starting behavior of the side panel in Claude in Chrome, the browser extension for paid Claude plans. The panel begins in "Automatically approve" mode. In that mode Claude works continuously, reviews each action for safety, and pauses to ask when something needs her approval.

If she prefers another arrangement, she can switch to a different mode, and the side panel keeps her choice for future sessions, so she doesn't need to set it again each time. The "Claude in Chrome permissions guide" in the Help Center explains more. Even with safety classifiers, Claude in Chrome is still risky, and "Use Claude in Chrome safely" should be read before use.